**Two of our history edits are tiny. Any harm in fixing both in the same commit?**

Keep them apart. When you migrate a harness to preserved thinking on the Claude API (Claude Fable 5.1, Claude Haiku 5.5 and other supporting models), each fix should be its own diff covering one cause or one attribution line. An attribution line is a line that `prefix_diff.py` prints for a single edit to already-sent content, like `messages[2] (user) content[1] (text) removed`.

Separate diffs let you revert one change cleanly and attribute a measured effect to the change that produced it. The test for each is specific: rerun `prefix_diff.py` on the first-break pair, the requests where the conversation first broke, and the fix is right when its own line has disappeared.